Reading the error type string from a failed Claude API call takes slightly different code depending on the SDK language. A Go developer calls the method `.Type()`, while a Java developer calls `.errorType()`. In Python, TypeScript, Ruby and PHP the value is a property named `.type`. Whichever form is used, the result is a string like `"invalid_request_error"` that identifies the kind of error.